A seed and bulb wholesaler wants Claude to caption photos of its whole range and also to translate 180,000 one-line label texts. The developer is writing the function that splits this work into chunks and needs a rule for when to close one.

Claude's Message Batches API caps each Message Batch, a set of Messages requests submitted together, at 100,000 requests or 256 MB in size. Whichever limit is reached first applies. The splitter has to track both a request count and a running total of size.

The label translations exceed 100,000 requests, so they need at least two batches however small each line is. The photo requests are larger, and a batch of them could hit 256 MB long before the count approaches 100,000. Closing a chunk before either number is crossed keeps every batch within bounds.